Threads in redesigned Claude projects, the Claude Code sessions that do a project's work, ran in the cloud when the beta launched on September 17, 2026. Anthropic said at the time that running on the user's machine, alongside local tools and code and behind the user's network, was "coming very soon." Local execution was therefore announced but not yet available at launch.